**Channels Claude can search** is a Claude Tag setting that determines where workspace search in Slack finds messages. It has two values. **All public channels**, the default, covers public channels across the workspace, including ones Claude hasn't been added to. **Only channels Claude is in** narrows search to the public channels Claude has been added to. Neither value includes private channels, and workspace search is unavailable in a channel that includes a guest.